**We have someone joining the team Monday. Does she have to build her own message sweep setup in Claude Cowork from scratch?**

Not if you've saved yours as a skill. A custom /message-sweep skill, made in Claude Cowork from your topic-grouped sweep of Slack, Teams and Gmail, carries your channel list and your skip rules (which messages to leave out). That skill can be shared. Your new colleague inherits the watch-list of channels on her first day, and existing teammates who follow the same channels get the same sorted morning sweep that you do.